**Working with PDFs, spreadsheets and documents in Claude's sandbox**

When a Claude API request involves PDF files, Claude has pypdf, pdfplumber, pypdfium2, pdf2image, pdfkit, tabula-py, reportlab[pycairo] and Img2pdf ready to use. Spreadsheet tasks can draw on openpyxl, xlsxwriter and xlrd, while python-pptx and python-docx cover presentations and word-processing documents. The packages pillow and pyarrow complete the group. None of them has to be installed, since they are the file processing libraries pre-installed in the Python sandbox of the code execution tool.